Real-world, long-horizon work toward novel research discoveries in biology could lead to significant risk, and Claude Fable 5 is more capable at it than Claude Opus 5, even though the latter is stronger in biology than Claude Opus 4.8. Because of that gap, questions on life sciences, chemistry or biology don't cause a fallback (a switch to a less capable model) when they are sent to Opus 5. Safeguards still exist for these subjects on Opus 5, and they resemble those of Opus 4.8.